Most of the technology budget at a mid-sized publisher goes to keeping old systems running and paying the rare specialists who understand them. The managing director would like money left over for new products and asks what would free it.

Anthropic's Code Modernization Playbook presents financial gain as the most significant of the returns it describes: "Most significantly, code modernization can translate to financial gains." Code modernization here means moving legacy systems to modern languages, frameworks and architectures.

The playbook explains how the savings arise. Operational expenses fall in two ways, through decreased maintenance costs and through a reduced need for specialized expertise. Teams that embrace modernization can then spend more resources innovating. Those two expenses are the ones weighing on the publisher's budget. The playbook also notes that modernization costs are often front-loaded and visible, while the returns compound over time.